Colleagues at a translation agency keep asking what the first build of the new glossary add-on for Claude contains, and the developer answers by pasting a changelog into chat. She also wonders which upload field sets the add-on's title.

The Plugins API, available to Claude Enterprise organizations, has a place for the changelog. `POST /v1/organizations/plugins` accepts an optional `release_notes` field of up to 5,000 characters. claude.ai shows that text in the plugin's version history, and the API returns it on the version.

No form field sets the title. The plugin's `name`, `display_name`, `description` and `manifest_version` all come from the uploaded files, so she edits those files before packaging. In the Python SDK:

```python
client = anthropic.Anthropic()

with open("dist/glossary-helper.zip", "rb") as archive:
    plugin = client.organization.plugins.create(
        files=[archive],
        release_notes="Adds French and German term lists",
    )
```

The Enterprise Admin API key must carry the `write:plugins` scope.